# Whose pixels? Coordinates in computer use

Every position that passes between Claude and an application using `computer_toolset_20260801` is measured in one space: the pixels of the full-display screenshots that the application returns, counted from the top left. Several details of the Claude API's computer use toolset follow from this rule.

The first concerns the declaration. Earlier tool versions took `display_width_px`, `display_height_px` and `display_number`. The toolset entry has no use for them, since the screenshots set the frame, and a request that includes any of the three fails with an `invalid_request_error`.

The second concerns the calls. Each arrives as a `tool_use` block with an `id`, the member tool in `name`, the marker `"toolset_name": "computer"` and an `input` specific to that member. Here the point `[500, 400]` is a screenshot position, and the wheel turns three clicks downward:

```json
{
  "type": "tool_use",
  "id": "toolu_01Yc5h8UmZ2xNv4qA7bP9fRd",
  "name": "scroll",
  "toolset_name": "computer",
  "input": {
    "coordinate": [500, 400],
    "scroll_direction": "down",
    "scroll_amount": 3
  }
}
```

A `zoom` call with `{"region": [100, 200, 400, 350]}` names its two corners in the same space, and coordinates after a zoom still refer to the full screenshot.

The rule also runs from the application toward Claude. A `cursor_position` call has the input `{}`, and the reply is a brief text such as `X=512, Y=384`, expressed in screenshot pixels. An application that shrinks its screenshots must scale Claude's coordinates back up before acting on the real display.

A second frame appears when the browser use tool, which is meant for tasks confined to webpages, is declared in the same request. The two toolsets work independently, each with its own coordinate frame. Both have members such as `screenshot` and `key`, and the `toolset_name` value shows which toolset a call belongs to.